**Recent errors** is a list in the endpoint health area of the Claude Enterprise Inference hooks settings page. Every entry gives the time of the failure, an error type, and a category. `webhook_error` marks a problem with your AI security server's endpoint or the connection to it, while `relay_error` marks a failure inside Anthropic's systems. The list holds the 10 most recent failures and clears an hour after the last one. Request content and your endpoint URL never appear in it.